To estimate how much reasoning each job consumed, a subtitle translation service counts the tokens in the visible translation and subtracts them from the billed output. The estimate is rough, and the developer wants a real figure.

The Messages API began supplying one on May 27, 2026. Responses gained `usage.output_tokens_details.thinking_tokens`, which reported how many of the billed output tokens were extended thinking, the reasoning Claude does apart from its visible answer. No beta header was required. The service streams its translations, and streaming has a catch: the breakdown appeared only on the final `message_delta` event. Logging code should therefore wait for that last `message_delta` and read the value there, since earlier events in the stream don't carry it. For requests that aren't streamed, the field is in the response's `usage` data.